The next-steps decision tree is the set of options that closes a Privacy Impact Assessment written by `pia-generation`, a skill in the `privacy-legal` plugin of Anthropic's `claude-for-legal` repository. It has five default branches: draft the X, escalate, get more facts, watch and wait, and something else. The skill calls these "a starting point, not a lock-in" and instructs Claude to customize the options to what the skill just produced.